**Deferred revenue sits in current liabilities and deferred taxes in non-current in the initiating-coverage template, right?**

Right. The balance sheet template in Task 2 of the initiating-coverage skill, from the equity-research plugin in Anthropic's anthropics/financial-services repository, splits liabilities into two groups. Current liabilities have five lines: Accounts Payable, Accrued expenses, Deferred revenue, Current debt and Other current liabilities. Non-current liabilities have three: Long-term debt, Deferred taxes and Other non-current. Each group gets its own subtotal, and Total Liabilities follows. Debt therefore appears in both groups, as Current debt in the first and Long-term debt in the second.